**Bedrock settings that have no effect on Mantle**

If a setting such as `inferenceBedrockProfile`, `inferenceBedrockAwsDir`, `inferenceBedrockAwsCliPath`, `inferenceBedrockServiceTier` or any `inferenceBedrockSso*` key does nothing in a Claude Desktop on 3P (third-party inference) deployment on Amazon Bedrock Mantle, that is expected: this provider ignores them. Region, token and base URL are the values it reads, through `inferenceBedrockRegion`, `inferenceBedrockBearerToken` and `inferenceBedrockBaseUrl`. The shared prefix exists because Mantle reuses the `inferenceBedrock*` names.